**On a Claude Code self-hosted runner, where does a clone go if two different hosts have a repository with the same owner and name?**

Since Claude Code 2.1.329, the clone from the second host name goes under this path in the runner's base folder:

```
_repos/clones/<host>/
```

No existing clone is moved by this change.

The same release changed a separate case that needs more attention. A repository with unusual characters in its address path is cloned anew into a new folder. The old clone stays where it is, but any rules and volumes that name the old folder stop applying.